OpenTelemetry export is the Claude API feature that sends traces of Messages API requests and Managed Agents sessions to an observability platform, with no change to your application code. The API can emit one span, a unit of trace data, for each model request and one for each tool use that the API runs. Your organization chooses the third-party platform that receives them. After delivery that service holds the data, outside Anthropic, and its own retention and access controls apply.